**Anatomy of a resuming request in a batch**

A resuming request in a Claude Message Batch, under the Resumable Messages beta, has three requirements. It carries the token from the paused result:

```json
"resumption": { "type": "enabled", "token": "Er0BCkYIBxgC..." }
```

It isn't streamed, because batches have no streaming support. And it ends with one `assistant` message holding the `content` blocks (C#, Go: `Content`) from every response in the turn, which gives Claude its earlier output. When no block has been completed yet, that message is left out.